**A short text block in a Compliance API remote session transcript says `truncated: true`. I thought that flag was only for huge messages?**

Size is just one trigger. A `text` block gets `truncated: true` when its text exceeded the server-defined maximum of approximately 1 MiB and was shortened, or when it is Claude Code's placeholder for content too large to store. For some products a session comes back as the messages of the user's chat, and there the flag is also true when part of the message is left out, for example its files, the words before an edit, or wording an app added for the assistant.

The reverse inference is unsafe as well: `truncated: false` doesn't show that the text is everything the assistant received.